`web_search` and `web_fetch` run on Anthropic's servers even when a Claude Managed Agents session uses a self-hosted sandbox, so your firewall does not govern them. Their controls are the agent toolset settings `enabled`, `allowed_domains` and `blocked_domains`, plus the organization's web settings on the Console's Capabilities page. The sandbox's own egress, meaning outbound traffic from your container, is a separate matter. No default restriction applies to it, and it can reach whatever your VPC or firewall allows until you narrow that yourself.